**Stopping the Microsoft 365 connector from falling back to a browser**

On Linux, or on a Windows or macOS device without a working OS identity broker, the local Microsoft 365 connector in Claude Desktop on 3P switches its Entra sign-in to the system browser. The broker is the native Microsoft sign-in component that the connector otherwise uses. An administrator who prefers a failed sign-in over that browser fallback can get it in Claude Desktop 1.49585.0 or later by setting `microsoftAuthBroker` to `required`.